**`ArgumentException` when constructing `AnthropicClient` after moving to the C# SDK v13. Worked on v12. Why?**

Check whether you set two credentials. In version 13 of the Anthropic C# SDK (API version `2026-10-21`), a client authenticates with one of `ApiKey`, `AuthToken` or `ClientOptions.Credentials`, and setting a second throws `ArgumentException`.

```csharp
// v12 sent both; v13 throws an ArgumentException
AnthropicClient client = new() { ApiKey = apiKey, AuthToken = token };
```

Keep just the one you want, for example the token:

```csharp
AnthropicClient client = new() { AuthToken = token };
```

A `null` value is not treated as a credential. That matters when you change the credential on a `ClientOptions` object you built yourself: assign `null` to the old property first, and then set the new one.